**Trying to reproduce the cost figures from Anthropic's elapsed-time clock tests. What billing assumptions should my spreadsheet use?**

Count model tokens only, at Claude Opus 5.5's public list prices; the evaluation harness's tools add no charges. Model prompt caching as a customer would be billed when setting a cache breakpoint at the end of each request with the 5-minute cache lifetime. Under that assumption, an ordinary request reads the previous request's prompt from the cache and writes the remainder. Two cases write the entire prompt instead: the first request of an attempt, and any request that starts more than 5 minutes after the one before it. A task's cost is its requests priced under those rules.